SDK types in `@anthropic-ai/sdk` cover the data structures that TypeScript code exchanges with the Claude API, and they are the types to use for all of them. `Anthropic.MessageParam`, `Anthropic.Message` and `Anthropic.Tool` are three examples, and the list is not limited to those. Writing a custom interface that duplicates one of these shapes is discouraged.

```typescript
import Anthropic from "@anthropic-ai/sdk";

const history: Anthropic.MessageParam[] = [
  { role: "user", content: "Explain recursion in one sentence." },
];
```